`secret` is a value that Anthropic puts on a claimed work item, the unit of work that a self-hosted Claude Managed Agents worker takes from its queue. Its environment variable name is `ANTHROPIC_WORK_SECRET`. Each session has its own, and you never generate it. The secret allows two things: posting that session's events, and reading and writing the memory stores attached to that session. Only the sandbox serving the session should receive it. Images, shared volumes and logs must stay free of it.